**Freeze-and-replay or rename: tool changes without `inline-tools-2026-09-15`**

Freeze-and-replay and rename are the two ways to handle a changed tool definition on Claude models with preserved thinking, which bind thinking blocks to the `tools` sent, when the `inline-tools-2026-09-15` beta is unavailable. Freeze-and-replay is simpler and recommended: fix each tool's text for the life of the conversation and resend it, stale but valid. Rename is strictly append-only under `mid-conversation-tool-changes-2026-07-01`: declare the revision under a new name with `defer_loading: true`, announce it with `tool_addition`, and withdraw the old name with `tool_removal`.